**Pyvar Operational Risk: a briefing on the Claude marketplace plugin**

Pyvar Operational Risk is a plugin listed on the Claude marketplace at claude.com/marketplace/plugins/pyvar-operational-risk. Its listing offers 44 operational-risk functions and summarizes them in one line: "44 functions: LDA, AMA, SMA, RCSA, KRI, scenario, BEICF, cyber/model/IT risk". The page carries an "Add to Claude" button.

*What it contains.* A single item appears under "What's included": a skill named `pyvar-operational-risk`. According to the listing, this skill runs pyvar's 44 operational-risk functions on the live pyvar.com API.

*What the functions do.* The skill's description names several kinds of work, given here with the usual meaning of each abbreviation:

- Basel SMA capital, where SMA is the standardised measurement approach.
- The loss distribution approach (LDA), which the description groups with AMA, the advanced measurement approach, as "LDA/AMA".
- OpVaR, or operational value at risk, named alongside the loss distribution approach.
- RCSA scoring, where RCSA means risk and control self-assessment.
- KRI breach detection, where a KRI is a key risk indicator.
- Scenario analysis.
- BEICF, meaning business environment and internal control factors.

These items are not the whole scope. The plugin's summary line also lists three further risk areas, which are cyber risk, model risk and IT risk.